# Launch-day plan: trying a new model on Claude Platform on AWS

New Claude models typically arrive on Claude Platform on AWS the same day they launch on the first-party Claude API. This plan keeps a trial ready for that day.

**Know the baseline.** The platform offers Claude Fable 5.2, 5.1 and 5; Claude Opus 5.6, 5.5, 5, 4.8, 4.7, 4.6 and the deprecated 4.5; Claude Sonnet 5.6, 5.5, 5 and 4.6; and Claude Haiku 5.5 and 4.5.

**Size the test prompts.** A model's context window is the same on both platforms, so the first-party per-model limits apply.

**Send trials to a separate workspace.** The shell's `ANTHROPIC_AWS_WORKSPACE_ID` may name production. Passing `workspace_id` to the Python client (in beta) overrides it. This run uses Claude Opus 5.6:

```python
import sys
from anthropic import AnthropicAWS

client = AnthropicAWS(workspace_id=sys.argv[1])

message = client.messages.create(
    model="claude-opus-5-6",
    max_tokens=1024,
    messages=[{"role": "user", "content": "Hello!"}],
)
print(message)
```

Teammates using other SDKs set `workspaceId` (TypeScript, PHP), `WorkspaceID` (Go), `.workspaceId()` (Java), `AwsClientOptions.WorkspaceId` (C#) or `.workspace_id()` (Rust).

**Check retention terms first.** An organization with a Zero Data Retention (ZDR) arrangement should confirm that the arrangement applies to Claude Opus 5.6 before calling `claude-opus-5-6`.

**Allow for delay.** Same-day availability is typical and not guaranteed, so confirm that a new model is offered before scheduling work around it.